**Turning on unbuffered argument streaming for a tool**

To receive a tool's arguments from the Claude API as fast as Claude produces them, add one key to that tool's definition. In Python, an existing schema dictionary can be unpacked and extended:

```python
tools=[{**save_article_schema, "eager_input_streaming": True}]
```

The switch sits on the tool definition, so it is chosen per tool. Because the API then stops validating the argument JSON, parsing code needs to be ready for malformed input. The feature is fine-grained tool calling, and the key that activates it is `eager_input_streaming`.